A shift supervisor would like the morning numbers to appear automatically in his team's Teams channel, with a copy saved into the company's Microsoft 365 files. He asks whether the Claude for Manufacturing plugin can be counted on to do that.

It cannot be assumed. The plugin's artifact style guide, which governs the pages its skills build, calls this the constraint that shapes everything: Microsoft 365 (M365) is read-only by default. Write access is something an admin has to opt in to, and Teams has no write path at all. For that reason no skill in the plugin may assume it can post a message or write a file back into M365. The supervisor gets the deliverable in the conversation, and he places it where his team will see it.